**Q: Is there a command in Anthropic's PDF Viewer plugin for putting my signature on a document?**

Yes. The PDF Viewer plugin, published in Anthropic's GitHub repository anthropics/knowledge-work-plugins, includes the `/pdf-viewer:sign` command. It adds a visual signature or a set of initials to a PDF by placing an image annotation on the page, so what appears is a picture of your signature. The command's argument hint is `[path-or-url] [signature-image-path]`: first the PDF, given as a path or a URL, and then the path to the signature image. The result is not a certified or cryptographic digital signature.